A customer service manager at an online pet supplies shop has a few reps who are confident with AI and many who avoid it. She also hears that staff doubt the company is serious about these skills. She wants to close the gap and show that it matters.

Anthropic's Enterprise AI Transformation Guide for Retail describes two programs that fit. Peer mentorship programs pair experienced AI users with beginners, which the guide says builds skills while creating support networks. Certification programs validate competency, and according to the guide they signal organizational commitment when tied to promotion decisions. The manager can match each confident rep with a hesitant one and propose that certification count toward promotions.